The maintainer of a support-ticket tool plans to change how her TypeScript app signs in to Claude on Microsoft Azure, and she fears rewriting every place that asks the model a question.

Those calls can stay as they are. With an `AnthropicFoundry` client from the Anthropic SDK for Microsoft Foundry (`@anthropic-ai/foundry-sdk`), a message goes out through `client.messages.create` and the reply is found in `message.content`. The request looks identical under an API key and under Azure AD (Microsoft Entra) authentication; the difference lies in the constructor options.

```ts
import { AnthropicFoundry } from '@anthropic-ai/foundry-sdk';

const client = new AnthropicFoundry({
  apiKey: process.env.ANTHROPIC_FOUNDRY_API_KEY,
  resource: 'example-resource', // your Foundry resource name
});

const message = await client.messages.create({
  model: 'claude-sonnet-5-6',
  max_tokens: 1024,
  messages: [{ role: 'user', content: 'Hello, Claude!' }],
});

console.log(message.content);
```